Work that began in code can still be viewed in a browser on a self-hosted Claude Managed Agents server. A session started through the API opens in the server's console, provided the signed-in person's role can see it; one created with the server API key is visible to administrators alone. To find it, go to the sidebar, choose **Sessions**, and pick it.